**What does testing and review need for Continue with Claude on a connector? Infrastructure, people, both?**

Both. On the infrastructure side, you need a test server, meaning a copy of your connector together with its authorization server. It must be a copy that your listing doesn't use.

On the people side, testing and review call for a Console Admin who also manages your listing on claude.ai, and who does so with the same Claude account. An Admin in the Claude Console and a different person handling the listing doesn't satisfy this, and neither does one person with two separate accounts. Both items are prerequisites for connector sign-up, which is part of the signing in with Claude beta.